Twice the accuracy of Claude 2.1, and better results than peer models on most common evaluation benchmarks for AI systems: Anthropic made both claims in its customer story about Perplexity, the conversational answer engine. The model credited with being 2x more accurate and leading on those benchmarks was Claude 3 Opus, which Perplexity's paid users could choose alongside Claude 3.5 Sonnet.